**Programmatic tool calling for tasks with many chained calls**

Programmatic tool calling is the recommended choice in the Claude API when a task chains many tool calls. It has Claude compose the calls into a script that runs in the code execution container and returns only its final output. Standard tool use repeats a cycle at every step: Claude calls a tool, the result enters the context, Claude reasons, and the next call follows. Latency and tokens accumulate along the chain, although most of the intermediate data is never needed again.